A raw-API probe of effort switching, run on a current top-tier Claude model, measured how top-level effort changes affect the prompt cache. On 3 of 3 effort switches, the full prompt prefix was re-billed. On 9 continuations that kept the same effort, the full prefix was re-billed in none. The result supports re-checking cache health after each effort change on the Claude Messages API.